`match` is an object inside the federation rule shown in the example response of the Claude API's beta Get Federation Rule endpoint. A federation rule evaluates match conditions before minting an OAuth access token for an external OIDC identity's resolved target. The example `match` has four keys, with placeholder values:

```json
"match": {
  "audience": "audience",
  "claims": {
    "foo": "string"
  },
  "condition": "condition",
  "subject_prefix": "subject_prefix"
}
```

The `claims` key holds a map of string values.